Sending the same answers twice because a poll was retried is the non-idempotency that the authors of SEP-2663 (MCP Tasks Extension, created 2026-04-27) wanted to avoid. A combined read-and-write call would also tie reads to the eventual consistency of writes and complicate caching or deduplication by intermediaries. These costs explain why the draft idea of carrying `inputResponses` (a client's replies to a task's input requests) on `tasks/get` was abandoned, leaving writes to `tasks/update`. SEP-2663 is a Final, historical record of this Model Context Protocol design, not the current specification.